In `/math-proof:siege`, a skill of the math-proof plugin for Claude Code, the orchestrating session does not read the answer files that workers produce. The most it does with one is confirm that it exists, using `test -s`. Deciding which answers are finished is the job of the skill's bookkeeping script, through its `answers` command, and the orchestrator never makes that decision on its own.